A catering company orders for eight people nearly every time, and staff would rather not type the number on each run. The date is different, because no date would be right by default. Developer Yuki is writing the request as an MCP prompt, a saved message that an MCP server offers, using the MCP Python SDK.

Each parameter of the function becomes an argument that a person fills in. Giving a parameter a default value lets people leave that argument out, while a parameter with no default must be supplied.

```python
@mcp.prompt()
def plan_lunch(day: str, people: str = "8") -> str:
    """Plan lunch. Give the day as a date like 2027-03-01."""
    return f"Plan a lunch for {people} people on {day}."
```

Here `people` is optional and `day` is required. If someone omits the date, Claude Code doesn't run the prompt and replies that `day` is missing.